An `IZoomVideoSDKDelegate` subclass in the Zoom Video SDK for Linux must implement a long set of stub callbacks, says the Zoom plugin's video-sdk/linux skill. They include share callbacks (`onUserShareStatusChanged`, `onShareContentChanged`, `onFailedToStartShare`, `onShareSettingChanged`), file transfer (`onSendFileStatus`, `onReceiveFileStatus`), network status and annotation callbacks, plus `onAudioLevelChanged`, `onSpokenLanguageChanged`, `onChatPrivilegeChanged` and `onSpotlightVideoChanged`. Many more cover live stream, subsession and broadcast. Callbacks vary by SDK version, so the complete current list is in `zoom_video_sdk_delegate_interface.h`.

```cpp
virtual void onShareContentChanged(IZoomVideoSDKShareHelper*, IZoomVideoSDKUser*, IZoomVideoSDKShareAction*) override {}
virtual void onFailedToStartShare(IZoomVideoSDKShareHelper*, IZoomVideoSDKUser*) override {}
virtual void onSendFileStatus(IZoomVideoSDKSendFile*, const FileTransferStatus&) override {}
virtual void onReceiveFileStatus(IZoomVideoSDKReceiveFile*, const FileTransferStatus&) override {}
```